**`OpenTelemetryOptions`, `OpenTelemetryContentMode` and `OpenTelemetryRequestOptions`**

`OpenTelemetryOptions`, `OpenTelemetryContentMode` and `OpenTelemetryRequestOptions` are the Anthropic Java SDK classes for configuring OpenTelemetry tracing, and all three live in `com.anthropic.core.opentelemetry`. The first carries a client's tracing options, the second supplies content mode values such as `CONTENT`, and the third holds per-call options such as a conversation ID. `RequestOptions`, which takes the per-call options, sits one level up in `com.anthropic.core`.

```java
import com.anthropic.core.RequestOptions;
import com.anthropic.core.opentelemetry.OpenTelemetryContentMode;
import com.anthropic.core.opentelemetry.OpenTelemetryOptions;
import com.anthropic.core.opentelemetry.OpenTelemetryRequestOptions;
```